A HIPAA-ready Enterprise plan treats the two parts of a Security posture attestation in claude.ai differently. An attestation records how the organization stands on a security control, and Anthropic stores its fields, such as the control and the value. The comment, which is the written answer saved with an attestation, usually cannot be saved on this plan. Any comment that has been saved is stored.